Setup help is what the software vendor contributes to the bucket and key; holding them is up to the customer company. The customer's team likewise reviews each Safety Case. These responsibilities come with using Enterprise Frontier Safeguards (EFS), Anthropic's beta program, on Claude requests that pass through a vendor's product. For those same requests, a company can't rely on Enterprise Data Controls, which doesn't cover them.